Claude Design, the feature for creating designs and interactive prototypes by chatting with Claude, accepts a codebase as context for a design, alongside material such as screenshots. Large codebases are among its known limitations. A very large repository can cause lag or browser issues, so the suggestion is to consider linking such a repository from Claude Code instead. Work can move between Claude Design and Claude Code while staying synced.